A property management assistant books repairs for tenants. Its code repeats the same chore of running a tool and returning the output, has timing code pasted around every API call, and stalls whenever a contractor's quote system is slow to reply.

The tool runner, an SDK helper on Claude Platform, takes over the chore: it runs the tool-use loop, executing the developer's tools when Claude calls them and sending the results back.

SDK middleware gives the timing code one home. It is a hook in the Anthropic SDKs that runs the developer's code before each request is sent and after its response is received.

Async tools, a Messages API feature, fit the slow quote. The app answers that tool call right away, lets Claude keep working on the rest of the booking, and sends the tool's result when it is ready.